**Role removal test, Keycloak, self-hosted Claude Managed Agents: strip all the roles at once, or one by one?**

One by one. The test agent's Keycloak user starts with the role of every scope. For each role, remove only that role from the user, then have the agent call a tool that needs it. The session's deployment log must have `did not accept`. Put the role back and confirm that the same call works, using a new session and a vault credential with every scope for each call.

An agent that lacks a role still gets a token from Keycloak, and only the MCP server's audience and scope checks stop it. Repeat the role removal test after any change to roles.